**What is lost when a channel is removed from Claude Tag**

Sessions and their transcripts, memory, routines and the artifacts published from a Slack channel all disappear for good when the channel is removed from Claude Tag. Those items are deleted in the background, after the stored settings and the Bundle Targets, which go immediately. No restore exists for any of them. On the Slack side nothing changes: the channel remains and so do its messages. The request that does this in Anthropic's beta API is Remove Slack Channel, `DELETE /v1/organizations/claude_tag/slack_channels/{id}`.